Hoping to sound well informed, a developer who has just joined the Model Context Protocol (MCP) contributor Discord server considers having an AI model compose his answers to a design discussion. He plans to add "written with AI" under each message to stay honest.

That plan breaks the MCP AI Contribution Policy. The contributor Discord server has zero tolerance for AI-generated messages, and disclosing the AI use does not change this. The project values the server because some of its most productive human-to-human discussions happen there. Posting AI-generated messages can result in a ban from the `modelcontextprotocol` organization and its community spaces, and the ban can be permanent. To join the design discussion, he has to write the messages himself.